**Specific feedback for Claude A**

Claude A, the Claude instance that helps refine an Agent Skill, should be given two things when a problem appears: the current `SKILL.md` file and a concrete description of what was observed. The observation concerns Claude B, the instance doing real work with the Skill. An example message reads: "I noticed Claude B forgot to filter test accounts when I asked for a regional report. The Skill mentions filtering, but maybe it's not prominent enough?"